**Code review question: a teammate copied a PHP sample that creates the Managed Agents agent inline, and put it inside our request handler. Samples do it that way, so is it fine to ship?**

Ask for a change before merging. Samples that call `$client->beta->agents->create` in code illustrate the case where you must provision programmatically; they don't describe where the call should live in production. For Claude Managed Agents, agent creation is one-time setup work and stays out of the request path, because agents are persistent and are referenced by ID. The handler should read the stored agent ID and call only `$client->beta->sessions->create`. If nothing forces your team to create agents and environments from PHP, the recommended route is version-controlled definition files synced with the Anthropic CLI's `ant apply`.